Claude Opus 4.8 had uneven platform coverage for two of its features when it launched on May 28, 2026. Its 1M token context window was the default in four places: the Claude API, Amazon Bedrock, Google Cloud, and Microsoft Foundry. Fast mode, which generates output tokens significantly faster at premium pricing, was limited to one of them. For Claude Opus 4.8 it was a research preview available on the Claude API only.